**Some tool results in my Claude Opus 5.6 loop come back with no reasoning after them. Is something broken?**

Probably not. Interleaved thinking, the reasoning Claude does between tool calls, is part of adaptive thinking, so Claude decides which results need more thought. On supported models such as Claude Opus 5.6, Claude often skips thinking when the next call is obvious.

If it moves on faster than your task allows, you have two levers. One is to raise the effort setting. The other is to add a line to the system prompt that asks Claude to reflect on each tool result and plan before acting. In the Messages API, set `display` to `"summarized"` in the `thinking` parameter to read the thinking blocks in each response.